**With `expirationSeconds: 600`, does my long-running Kubernetes worker lose Claude API access after ten minutes?**

It doesn't. The Kubernetes `serviceAccountToken` projection writes a fresh JWT to the mount path and replaces it before `expirationSeconds` elapses, so the file gets a new token ahead of each expiry. The Anthropic SDK reads that file from disk on every exchange.

```yaml
- serviceAccountToken:
    audience: https://api.anthropic.com
    expirationSeconds: 600
    path: token
```

What you do need to watch is agreement with the Anthropic side. In Claude API Workload Identity Federation, the projected token's audience and lifetime must be the ones your federation rule expects. Here, the rule's `audience` matcher should be `https://api.anthropic.com`, the same value as in the projection.